**The default value of `workflows` on `multiagent_20261001`**

The `workflows` member defaults to enabled on the `multiagent_20261001` type in Claude Managed Agents (beta), so an agent with that type can start background runs of many agents unless told otherwise. Turning the feature off, for example to hold down the agent's cost, takes an explicit value. This Python block keeps a roster of copies of the agent while ruling out workflow runs:

```python
multiagent = {
    "type": "multiagent_20261001",
    "subagents": {"type": "enabled", "predefined_agents": [{"type": "self"}]},
    "workflows": {"type": "disabled"},
}
```